A temperature sweep, which compares results across values of the `temperature` sampling parameter, is what the checked-in Promptfoo configuration records for Anthropic's claude-cookbooks classification evaluation. The sweep was recorded on `claude-haiku-4-5`. This differs from the tutorial the evaluation accompanies, where Claude Haiku was used with its sampling settings left at their defaults. That tutorial is the notebook `guide.ipynb` in `capabilities/classification`.